`PREFLIGHT.md` contains a section called **Answers**, written by the `modernize-preflight` command of the code-modernization plugin for Claude Code. It lists the five questions that the command's Check 0 asks the human, and all five always appear. Under each one Claude writes the person's answer verbatim, with the instruction to "never paraphrase away a caveat". When a question has no answer, because the person skipped it or the question tool was unavailable (as in a headless run), Claude writes "an open item the human must fill in" beneath it.